**Rolling out MCP revision 2026-07-28 to some accounts of a Claude connector**

A connector that enables revision 2026-07-28 one account at a time needs a way to answer accounts that don't have it yet. Send them HTTP status `400` with a JSON body holding error `-32022`, and put the revisions available to them in `data.supported`. Without a rollout of that kind, the reply is identical for every account. In all cases it must be consistent across server instances and arrive well within two seconds. These rules govern `server/discover`, where your MCP server lists the experimental file transfer extension `io.modelcontextprotocol/files` for Claude.